Connection poolers, hand-written connection strings, proxies, firewalls with path rules, and model gateways surround the self-hosted Claude Managed Agents server and need review before an upgrade. From 0.17.0 or earlier, check the pooler and database strings for forms that stop the migration or the server. From 0.16.0 or earlier, also follow the steps for proxies, firewalls, and model gateways before you upgrade or change a proxy. Skipping them can make requests fail and sessions lose files.